Customers of Rahul's online shop have reported that pages feel slow since this morning. The shop runs on Render, and as the person on call he wants to see what the app has been recording and how it has been performing.

Render's official MCP server can stream logs and analyze performance metrics, which gives an AI app or agent both kinds of evidence. The Claude marketplace lists the server as the Render connector. The relevant tools are:

```
list_logs
list_log_label_values
get_metrics
```

The two log tools are `list_logs` and `list_log_label_values`, and `get_metrics` is the one for metrics. Rahul can ask in natural language for the shop's logs and its performance metrics, and the results come from the Render workspace that he has chosen.